In the `/customer-research` skill of Anthropic's customer-support plugin, the three lower source tiers out of five carry falling confidence ratings. Tier 3 (chat, email, calendar notes) is Medium, since it is informal and may be out of context or speculative. Tier 4 (web, forums, third-party docs) is Low-Medium, as it may not reflect the specific situation at hand. Tier 5 (inference, analogies, best practices) is Low, and the skill's note on it says: "Clearly flag as inference, not fact".